The five options of `clear_tool_uses_20250919` (`trigger`, `keep`, `clear_at_least`, `exclude_tools` and `clear_tool_inputs`) shape how Claude API context editing, a beta feature, removes old tool results. They share one limit. If your application answered a tool call with `status: "running"`, none of these options clears that call, and none clears the results that belong to it. A low `trigger` or a small `keep` value makes no difference for such a call.